**Q: I just started reading the beta Analytics types and ran into `BetaAnalyticsSingleDayActivitySummary`. I'm guessing each one of these is one day in the summaries results. Is that a fair reading?**

Your reading is right. In the Claude API's beta organization Analytics reference, `BetaAnalyticsSingleDayActivitySummary` is an object described as the "Per-day entry in the /summaries response." Each such object corresponds to a single day in what /summaries returns. It is a different type from the daily objects tied to one kind of item, such as `BetaAnalyticsProjectActivity`, which holds per-project activity data for a given day, and `BetaAnalyticsSkillActivity`, which holds per-skill activity data for a given day.